`zoom-video-sdk-android` is a skill in the Zoom plugin, a partner-built Claude plugin kept in Anthropic's `knowledge-work-plugins` repository on GitHub. Its file is `partner-built/zoom-plugin/skills/video-sdk/android/SKILL.md`. The skill covers the Zoom Video SDK for Android native apps, and its opening instruction reads: "Use this skill when building Android apps with custom real-time video sessions." The plugin that contains it is meant for planning, building, and debugging Zoom integrations.